Removing forced waits is the remedy for an idle lead agent in a coding agent built on Claude Fable 5.1. The lead agent is the one that delegates work, and subagents are the agents that carry out the delegated pieces. When the lead is no longer made to stop and wait for each subagent, average time to completion on coding tasks goes down. One caveat applies: Claude Fable 5.1 still often waits, even when it is free to continue.